**How many exceptions should an MCP tool catch?**

A developer adding error handling to a tool built with version 2 of the MCP Python SDK may wonder whether every conceivable failure needs its own `except` clause. It doesn't. The practical approach is to list the problems that are likely for this tool, with dropped connections and timeouts as typical cases, and to write a clear message for each one that Claude can read. Those anticipated failures are the expected exceptions, and swapping them for a `ToolError` gives Claude an explanation in place of a bare "Error executing tool" line.